# Code review: cross-session messaging settings in a shared Claude Code project

A pull request adds two keys to a repository's checked-in `.claude/settings.json`. They concern Claude Code cross-session messaging, the feature through which Claude sends text between your sessions with its `SendMessage` tool.

```json
{
  "isolatePeerMachines": true,
  "crossSessionInbound": "refuse"
}
```

The author's description reads: "Nobody can turn these off, and `/status` will show that they work."

**Comment on `isolatePeerMachines`.** The key does what you want. Before a message from Claude leaves for a session beyond this machine, Claude Code will ask the user to approve it explicitly. That holds in `bypassPermissions` mode as well, although that mode skips ordinary permission prompts. A checked-in `.claude/settings.json` is able to switch this requirement on, but it can't switch it off. Your `true` isn't final either: the `--settings` flag or another higher-precedence settings source can override it.

**Comment on `crossSessionInbound`.** A value of `refuse` has Claude Code discard the incoming messages that the setting covers. In this file, as in user settings, the `--settings` flag and other sources can override it. A developer who wants a refusal that wins over every other source should put it in `.claude/settings.local.json`.

**Comment on the test plan.** `/status` won't confirm the refusal. A refusing session looks unchanged in its own `/status`, and it looks unchanged in the listings that other sessions on the same machine produce. The way to confirm it is to read the settings files that apply to that session.

**Verdict.** Merge the settings, and correct the description to say that both values in this file can be overridden.